**I thought MCP-UI and the OpenAI Apps SDK were two rival ways of doing UI over MCP. Did anyone ever bring them together?**

Yes, and the document that did so is SEP-1865. It was proposed on 2025-11-21 and unified the MCP-UI approach and the OpenAI Apps SDK approach. SEP-1865 is the foundational proposal for MCP Apps, the official extension for interactive user interfaces over the Model Context Protocol (MCP).

If you want to understand where MCP Apps came from, SEP-1865 is the proposal to read. The MCP Apps Working Group, which defines and maintains the extension, names it as the foundation of its work, and the group's membership includes people from MCP-UI, Anthropic, OpenAI and Google.